A city planning office wants AI help assessing a redevelopment proposal that touches traffic, housing costs and local business at once. One general-purpose assistant keeps handling some parts well and skimming others.

Anthropic's guide "Building Effective AI Agents" describes an approach for problems like this that exceed what a single generalist system can do: a multi-agent architecture, which coordinates multiple specialized agents. Instead of one AI model handling everything, the task is decomposed into parts, distributed across agents and executed by them, often with each agent having distinct expertise for specific types of queries. The results from the agents are then synthesized into one coherent response. For the planning office, that could mean separate agents for traffic, housing and commerce whose findings are combined into a single assessment.